**Design note: a small Python harness for testing a client stack against the prefix check**

*Goal.* Detect whether anything between our code and the Claude API alters conversation content ahead of a preserved thinking block. Such a change fails the prefix check, which compares that content with what the block recorded. The harness uses the Anthropic Python SDK and `claude-opus-5-6`.

*Call shape.* Every turn goes through the beta Messages method, and the complete `response.content` is appended as the assistant message.

```python
def run_turn(client, messages, text, last_turn):
    messages.append({"role": "user", "content": text})
    response = client.beta.messages.create(
        model="claude-opus-5-6",
        max_tokens=16000,
        thinking={
            "type": "adaptive",
            "block_binding": {"prefix_mismatch_behavior": "drop_block"},
        },
        system="Answer briefly." if last_turn else anthropic.omit,
        messages=messages,
        betas=["thinking-binding-controls-2026-08-01"],
    )
    messages.append({"role": "assistant", "content": response.content})
    for entry in response.input_transformations or []:
        if entry.type == "thinking_dropped":
            print(entry.type, entry.path, entry.reason)
```

*Why `anthropic.omit`.* It leaves `system` out of the earlier turns, so the last turn's system prompt is a deliberate prefix change that shows the harness can detect a failure.

*Expected result.* Over three turns that each produce thinking, the third response lists `messages.1.content.0` and `messages.3.content.0` as `thinking_dropped` with reason `prefix_binding_mismatch`. Under `"error"`, that request would return the 400 error saying the block is bound to a different conversation.

*Follow-up on unexpected entries.* Where a third-party proxy or library sits in the path, we compare the request it forwards with the request we built. Where we merely suspect a problem, we capture the request bodies of a conversation containing a compaction or a tool change, and compare each with the previous one minus its new turns.